An office manager notices that his question about the new desk supplier returned every detail, while his question about the office move returned a short overview with an offer to say more. He wonders whether something went wrong. The difference matches the design of the knowledge-synthesis skill in the enterprise-search plugin from Anthropic's knowledge-work-plugins repository. That skill combines search results from several company tools into one answer, and it scales its summarization strategy to the number of results.

There are three tiers. Small result sets (1-5 results) need no summarization, and Claude is told to give the user everything. Medium result sets (5-15 results) are grouped by theme, with a summary for each group. Large result sets (15+ results) get a high-level synthesis with the option to drill down. The tier is chosen in the skill's final workflow step, Format, which picks the detail level for the result count.